**Claude Design is basically a mockup tool for product designers, correct?**

Not anymore. Nate Parrott, the Anthropic designer who built it, says the team stopped describing Claude Design as a tool for product mockups. It became a tool for any kind of visual communication, and he lists slide decks, landing pages, one-pagers printed as a PDF, emails, animations and visuals to share on social media. Parrott calls it "one click above product design." By that he means a place to collaborate with Claude on visuals whose main purpose is communication and ideation.